Two versions of a garden layout agent run side by side, one on Claude Haiku 4.5 and one on Claude Haiku 5.5. Both reason and call a plant database, and then the user types a normal follow-up. Only the first loses much of its reused conversation.

This is model-specific behavior of Claude API prompt caching when non-tool results, such as typed text, are passed to a request with thinking. The tools and system caches always stay valid. Claude Opus 4.5 and later Opus models, Claude Sonnet 4.6 and later Sonnet models, Claude Haiku 5.5, and every Claude Fable and Claude Mythos model preserve thinking blocks by default, so the messages cache remains valid too. Other models, including Claude Haiku 4.5, strip all previously cached thinking blocks from context and remove the messages following them from the cache. Claude Haiku 5.5 avoids that loss.